An open alert reaches the client review prep doc only if it is tied to one of the household's accounts and either needs a reply or is marked urgent. Urgency doesn't admit firm-level or master-account items. Alongside the alerts come the account list (masked number, registration type, title, date opened) and scheduled money movement: recurring and upcoming transfers, each with direction, amount, frequency, next date and status. These three kinds of data make up the custodian-only group, which `/pre-meeting` in Anthropic's Claude for Financial Advisors plugin reads whenever the custodian is connected.